Tools, Add-ins is where a Mac user goes, and Home, Add-ins is where a Windows user goes, once an admin has finished deploying the Claude add-in to the organization from the Microsoft 365 Admin Center. Signing in follows activation on either platform. These two menu locations are how users turn on an admin-deployed Claude for PowerPoint.